**Lesson 31: "Find the limit: try something you expect to fail"**

"Find the limit: try something you expect to fail" is lesson 31 of AI Fluency for Scientists (beta) on Claude Academy, and it takes 5 minutes. The lesson teaches a way to test the limit of what Claude can do. The learner starts a new chat, chooses the most capable model in the list, and sends a hard task as one short prompt, without adding detail, to see how far the model gets.